**Retries ran out in the middle of a pending mismatch**

Say a control got a Look into verdict yesterday, meaning you act only if the mismatch between stored activities and Security posture results shows again. Today the Compliance API calls for that organization hit 429 and still fail after pacing and retries. Record no change, and leave the wait where it stands, neither advanced nor reset. The same treatment follows a 404, which the Security posture endpoint returns every run for organizations it does not serve. In both cases the organization counts as not read.